**Why relying on the default level is risky**

Moving an application from one Claude model to another can change the effort level it runs at if the request names none, because each model has its own default. A default may also be a poor fit: Claude Sonnet 4.6 defaults to `high`, while `medium` is its recommended level for most applications. Since the best starting point turns on model and workload, the recommended practice is to specify `output_config.effort` in Messages API requests.